**Got `repository_renamed` updating a Claude Tag Bundle. How do I find the new names?**

*Do I need to look up each repo on GitHub?*

The error response already has them. When the Claude Tag API (beta, Claude Enterprise only) refuses a Bundle repository update with `repository_renamed`, read `error.details.current_names`. That field pairs every former name with the repository's current name.

Say your saved list contains `acme/api`, and the field maps it to `acme/api-v1`. Replace `acme/api` with `acme/api-v1` in your list, do the same for any other mapped names, and send the Update Bundle Repositories request again. Send the full list on the retry, since entries omitted from a list you send are removed.